**Q: 404 and 429 are covered. What catches the leftover HTTP errors from Claude, per language?**

Each Anthropic SDK has a general class that follows the not-found and rate-limit clauses:

| SDK | Fallback class |
|---|---|
| Python | `APIStatusError` |
| Ruby | `APIStatusError` |
| PHP | `APIStatusException` |
| Java | `AnthropicServiceException` |
| C# | `AnthropicApiException` |
| TypeScript | `APIError` |

TypeScript needs one extra step. Its `APIConnectionError` is a subclass of `APIError`, so the connection check must come first and `APIError` goes after it. A C# chain, for comparison, reads `catch (AnthropicNotFoundException) ... catch (AnthropicRateLimitException) ... catch (AnthropicApiException)`. Keep the fallback below the status-specific clauses so that they still get their turn. The Go and Rust SDKs don't use this chain shape.